Searching a response for a percentage field turned up nothing for an analyst at a home insurance claims app, who wanted to chart how often developers keep Claude Code's suggested changes.

The Claude Code Analytics API gives raw counts, from which the rate can be computed. The `tool_actions` object in each record has four entries, `edit_tool`, `multi_edit_tool`, `write_tool` and `notebook_edit_tool`, for the Edit, MultiEdit, Write and NotebookEdit tools. Each holds the number of proposals the user `accepted` and `rejected`:

```json
"edit_tool": {
  "accepted": 45,
  "rejected": 5
}
```

Dividing accepted by accepted plus rejected gives 45 out of 50, or 90 percent, for the Edit tool in this record. For a team or a full day, she sums the counts across records first and divides afterward. The data comes from `/v1/organizations/usage_report/claude_code`, which requires Admin API credentials.